An enablement lead built one onboarding deck and shows it to everyone: marketers who use Claude's Chat, engineers on Claude Code, and analysts on Claude Cowork. The opening lesson is identical for all three groups, and he suspects that is a mistake.

Anthropic's AI Fluency Index supports his suspicion. Fluency has a shared structure across Chat, Claude Code and Claude Cowork, but each product has its own entry point. The Index calls this the signature move: the gateway behavior that, when present, most reliably lifts the other fluency indicators.

He can keep the common material and change what comes first. Each group's onboarding should open with its product's signature move. For the marketers in Chat that is iterating through follow-up turns. For the engineers in Claude Code and the analysts in Claude Cowork it is clarifying the goal before Claude starts working.